To save time, a team building an invoice-matching tool on Azure plans to reuse an old directory app entry for signing in to the Claude API. Before writing any access rule, they want to be sure the tokens look as expected.

In Workload Identity Federation (WIF), an Anthropic federation rule matches claims in a Microsoft Entra ID token. The standard Azure setup assumes v2.0 tokens, which Entra issues when the audience app registration has `requestedAccessTokenVersion: 2`. For a new registration, the `az ad app update` command sets it with this option:

```bash
--set api.requestedAccessTokenVersion=2
```

A reused registration may emit v1.0 tokens, and their claim names and values differ. The team should request a sample token from the platform's token endpoint, decode its payload, and read `ver`. A value of `2.0` means the standard claims apply. A value of `1.0` means the rule has to follow the v1.0 claims.